**Q: Building an MCP server with async tasks. Can I set `failed` whenever something goes wrong?**

Not for every problem. SEP-2663, the Tasks Extension proposal for the Model Context Protocol (created 2026-04-27, Final), gives `failed` a narrow meaning: the request failed because of a JSON-RPC error during execution. A task in that state includes an `error` field holding the JSON-RPC error details, as this TypeScript shape shows:

```ts
export interface FailedTask extends Task {
  status: "failed";
  error: JSONObject;
}
```

The status MUST NOT be used for errors that are not JSON-RPC errors. A tool call that returns a result with `isError: true`, for example, belongs under `completed`, with that output in `result`. The proposal describes the design as accepted; check the current MCP specification for changes made after finalization.